**Exact clicks for a second attempt on claude.ai**

*Fixed our KMS policy after claude.ai said "The encryption key couldn't be added." I'm looking for a Retry button. What do I press?*

Use the same button you started with. To retry adding a customer-managed encryption key (CMEK) on claude.ai:

1. Click **Add key** again. The dialog box opens with the details you entered earlier.
2. Select the checkbox.
3. Click **Continue**.
4. Click **Add**.

**Add** runs Anthropic's check on the key once more. If the same message comes back, the check failed again, so go back to the verification failure causes for your service, whether that's AWS KMS, Google Cloud KMS, or Azure Key Vault.